Tomás runs observability for a software team. He switched off the logging of Claude's answers to keep the log stream lean, but summaries written by Claude's helper agents keep appearing in records about tool calls.

The cause is **Auto mode**, in which new Code sessions in Claude Desktop on third-party (3P) start by default. In **Auto mode**, an agent passes its final response back as a tool input, whether it runs in the foreground or the background. Tomás's `otlpContentCapture`, the key that chooses which content the OpenTelemetry export carries, lists `toolDetails`, the category for tool input arguments:

```json
{
  "otlpContentCapture": ["userPrompts", "toolDetails"]
}
```

With `toolDetails` listed, the `tool_result` event for that call holds the agent's response, whole or in part, even with `OTEL_LOG_ASSISTANT_RESPONSES` set to `0`. Tomás has to decide whether `toolDetails` is worth listing, because the variable doesn't cover this route.